**Why the overnight report can run with nobody watching**

Leaving Chain 3, the overnight run behind a plant's morning production report, unattended is safe because no system of record gets written to; that is the reason the skill itself offers. Its work stops at four activities: reading, computing, pricing and proposing. This read-only design belongs to `daily-production-report`, one of the skills in the Claude for Manufacturing plugin.